`scvi.model.PEAKVI` is created, trained and checked in three calls in the PeakVI reference of the scvi-tools skill, from Anthropic's Bio-Research plugin. The scATAC-seq model gets 20 latent dimensions, two encoder layers and two decoder layers. Training runs for at most 200 epochs, with early stopping enabled and a batch size of 128. Plotting the `elbo_train` entry of the model's history serves as the training check.

```python
model = scvi.model.PEAKVI(
    adata,
    n_latent=20,      # Latent dimensions
    n_layers_encoder=2,
    n_layers_decoder=2
)

model.train(
    max_epochs=200,
    early_stopping=True,
    batch_size=128
)

model.history['elbo_train'].plot()
```